Every request in Omar's product begins with a long, cached set of instructions. He tracks API spending and worries that when Claude Fable 5 blocks a turn and it moves to Opus 4.8, he will pay to write that whole prefix to the cache a second time. He also assumes blocked requests cost nothing.

Two billing rules apply. First, some Claude Fable 5 requests that are blocked before any output are billed, so his budget can't treat blocks as free. Second, a cached prompt prefix carried over to the fallback request is billed at the reduced cache-read rate instead of as a new cache write.

How he gets that rate depends on his setup. When server-side fallback (the beta `fallbacks` feature of the Messages API) is not used, the reduced rate requires a fallback credit token. The Anthropic SDK's fallback middleware redeems that token for him.